An integration developer has two audiences for a store's morning summary: the merchandising team, who read prose, and an internal dashboard, which needs structured data and the details of each listing mentioned.

The scheduled-digest README in Anthropic's commerce-agents repository advises splitting the output of `run_morning_digest.py` along that line: deliver the `digest` field to systems and the text to people. Both are in the JSON result that the script writes when given `--out FILE`.

Digest items can also arrive with their underlying record attached, under one condition. An item whose `ref_id` a tool returned during the turn carries that listing or change record, through `enrich_digest`. The developer sends the text to the team and the `digest` field to the dashboard, and counts on an attached record for items that meet that condition.